The head of operations at a marketing agency has two questions about how staff use Claude. For the quarterly review she wants one overall picture across several weeks. For last Tuesday she wants to see which individual people were active.

The Claude API's beta Organization analytics endpoints split these two needs. Get Activity Summaries returns organization-wide activity summaries for a date range:

```
GET /v1/organizations/analytics/summaries
```

List User Activity instead returns activity per user for one given day:

```
GET /v1/organizations/analytics/users
```

The per-user list uses cursor-based pagination, so results arrive in pages and a cursor marks where the next page begins. She would use the summaries call for the quarterly review and the users call for Tuesday, walking through its pages until every person is covered.